An engineer who wants to make the case for Claude Code to coworkers has a resource aimed at that role. When the goal is internal advocacy, meaning recommending Claude Code within one's own organization, the playbook to reach for is called the Champion kit. Engineers acting as in-house advocates for Claude Code are its audience.